# A first-day tour of Claude Code for a new teammate

Slash commands control Claude Code from inside a session, and each one must come at the start of your message. Four of them make a reasonable first day.

**Morning: learn the features.** Run `/powerup`. It offers short interactive lessons with animated demos, which are meant for discovering what Claude Code can do.

**Before the first task: set approval rules.** Run `/permissions` (or the alias `/allowed-tools`). An interactive dialog opens for the allow, ask, and deny rules that govern tool permissions. Browse the existing rules by scope, add the ones you want, remove the ones you don't, and manage the working directories from the same place. If you work in the desktop app, make these changes in your settings files instead.

**First task: ask for a plan.** Before a large change, have Claude write down its approach ahead of the work:

```text
/plan fix the auth bug
```

The words after `/plan` are an optional description of the task to start with. Claude writes the plan in plan mode or in a sidebar before it begins the work itself. The full syntax is `/plan [open|description]`.

**Afternoon: background music.** `/radio` opens Claude FM, a lo-fi radio stream, in your browser. When no browser is available, Claude Code prints the stream URL in place of opening it.

Typing `/` at any time shows the commands available to you, and typing letters after it filters the list.